**Anything to prepare in my terminal before running Compose to change the server API key on self-hosted Claude Managed Agents? Our stack has an extra egress file and a custom project name.**

Three things. First, clear the Anthropic variables, or Compose passes their values to your server, which then uses them for model calls. Second, list every Compose file in `COMPOSE_FILE`, including `docker-compose.yml` and any `docker-compose.override.yml`. Third, export your custom project name as `COMPOSE_PROJECT_NAME`.

```bash
unset ANTHROPIC_BASE_URL ANTHROPIC_API_KEY ANTHROPIC_AUTH_TOKEN
export COMPOSE_FILE=docker-compose.yml:docker-compose.egress.yml
export COMPOSE_PROJECT_NAME=my-stack
```

Here `my-stack` stands for your own project name. The `unset` line applies to every stack, while the two exports are needed only with extra files or a custom name.